# Editor's corrections to an internal wiki draft on customer-held EFS buckets

The draft explains how our Claude Platform organization registers an Amazon S3 bucket that a customer holds for Enterprise Frontier Safeguards (EFS). Three passages need changes.

**1. Draft: "No preparation is needed beyond the bucket details."**
Add two steps. The admin reads what the customer can see before connecting the bucket. During the beta, the admin also talks to our Anthropic account team before attaching the bucket or registering the customer's key, since the attach can affect whether Transcripts and Safety Cases arrive in our organization's buckets, including our own.

**2. Draft: the Python sample has no user profile.**
Replace it with the version below. The profile can't be added after the connection, and without it other customers' data can end up in the bucket.

```python
import anthropic

client = anthropic.Anthropic()

storage = client.beta.organization.external_storage.create(
    display_name="Example Co retention",
    user_profile_id="uprof_011CZkZCu8hGbp5mYRQgUmz9",
    provider_config={
        "type": "aws",
        "account_id": "444455556666",
        "bucket_name": "exampleco-claude-retention",
        "region": "us-east-1",
    },
)

print(storage.id, storage.status.type)
```

The last line reads the ID and the status type from the object that `create()` returns.

**3. Draft: "The parameter has the same name in every SDK."**
It doesn't. The `user_profile_id` parameter of `POST /v1/organizations/external_storage` has these spellings:

| SDK | Spelling |
|---|---|
| Python | `user_profile_id` |
| Java | `userProfileId` |
| PHP | `userProfileID` |
| C# | `UserProfileID` |
| Go | `UserProfileID` |

Java and PHP differ only in the case of the final letter, so the wiki should list them on separate rows.